Website embed and native mobile are two of the surfaces in the Zoom plugin's Contact Center Integration guide, and the guide assigns each a different technique. A Zoom Contact Center website embed uses campaign/web SDK scripts with readiness gating. A native mobile integration instead follows the service lifecycle patterns of the Android/iOS SDK. The Zoom plugin is a partner-built Claude plugin in anthropics/knowledge-work-plugins.